In Terraform, `environment_id` is one of the settings on the Claude Tag Slack channel and Slack workspace resources, `anthropic_beta_claude_tag_slack_channel` and `anthropic_beta_claude_tag_slack_workspace`. When a channel or workspace stores a restricted runner pool, `environment_id` must be set to the pool's ID, which begins with `ccpool_`. The matching data source for one channel or one workspace returns that ID in `settings.environment_id`. The Claude Tag API is in beta and is available only to Claude Enterprise organizations.